Two data analysts at a retailer compared notes. When Claude wrote to Microsoft 365 from a new Code session, Beatriz was asked to approve, while Sam, on a newer build, saw no prompt. Neither had changed any settings.

The version explains it. Their company uses the built-in Microsoft 365 server in Claude Desktop on a third-party (3P) deployment. In Claude Desktop 20.12914.0 or later, the safety classifier decides, without a prompt, on most Microsoft 365 write tools in a Code session in Auto mode, and new Code sessions start in Auto mode by default. Before 20.12914.0, Claude asks before calls to Microsoft 365 write tools in a Code session. Eleven Microsoft 365 tools still ask in Auto mode when no policy covers them. To keep prompts for other tools, an administrator sets them to `"ask"` in `toolPolicy` before devices update.